**How do I disable Claude Code's auto memory for just one repo? An env var option would help too.**

For a single project's local sessions, add this to the project settings file that your sessions load:

```json
{
  "autoMemoryEnabled": false
}
```

This differs from the toggle in `/memory`, which writes the same `autoMemoryEnabled` key to your user settings at `~/.claude/settings.json` rather than to the project.

If you prefer an environment variable, set `CLAUDE_CODE_DISABLE_AUTO_MEMORY=1`, which disables auto memory in local sessions. Either route turns off the feature in which Claude saves notes for itself across sessions, and which is otherwise on by default in local sessions.